TARA, a tool that turns dashcam footage into a complete economic road appraisal, was built for a hackathon by one person, a transport engineer in Kampala. The description of the Code with Claude session about TARA says that the engineer worked solo and built it in 6 days. At the hackathon, TARA won the Keep Thinking Prize out of about 500 submissions.